**Design note: keeping a Claude API service running on Claude Max plan credits**

**Context.** A small service calls the Claude API from a Claude Console organization linked to a Max plan, which supplies $100 USD in included credits each billing cycle.

**Exhaustion.** The outcome depends on the organization's billing. One invoiced through Anthropic sales has usage past the included credits billed as usual. This service is not invoiced, so its monitoring alerts on the text that requests return when the balance is empty:

```text
Your credit balance is too low to access the Anthropic API. Please go to Plans & Billing to upgrade or purchase credits.
```

**Developer tooling.** Included credits exclude Claude Code. If the organization holds nothing else, a Claude Code session shows `Credit balance too low · Add funds: https://platform.claude.com/spending/billing`. The runbook treats this as a coverage issue, separate from the service running dry.

**Reducing demand.** Model choice and run frequency drive most of the cost. The service picks a model per task, applies prompt caching to repeated context, and sends non-urgent jobs to the Message Batches API at half the cost.

**More credit.** Upgrading to Ultra would deliver prorated credits at once and $200 USD per billing cycle thereafter. For a Google Play subscription, the $200 USD would come later, by the next renewal at the latest.

**Wind-down.** Should the plan be canceled, refunded, or downgraded to an ineligible plan, new credits cease when the plan ends. The service can spend credits already granted until they expire.